**Briefing: what a RED NDA means in the commercial-legal plugin**

*Context.* Anthropic's commercial-legal plugin, published in the claude-for-legal GitHub repository, contains the nda-review skill. It has Claude place each inbound NDA in one of three buckets: GREEN for routing to signature, YELLOW for a lawyer's look at specific items, and RED for stopping to talk to legal first. The meaning of each bucket stays constant, while the tests that decide placement are drawn from the team's playbook in `~/.claude/plugins/config/claude-for-legal/commercial-legal/CLAUDE.md`.

*Triggers.* An NDA turns RED in one of two ways. It may hit a position on the playbook's "never accept" list, or its structure may be incompatible with the team's standard posture. A team whose playbook requires mutual NDAs gets RED on a one-way draft. A perpetual term is RED where the playbook caps the term at a finite period, and so is governing law on the "never" list.

*Report contents.* Under the line "RED — do not submit, talk to legal first", every critical issue carries an exact quote from the NDA, the specific risk and the playbook position it violates. The recommended response is to use the company's own paper instead, push back with specific language, or walk.

*Ratings.* Each critical issue is scored twice, as flagged items in a YELLOW report are. Legal risk runs 🔴/🟠/🟡/🟢. Business friction runs 🔴 Blocks deals, 🟠 Slows deals, 🟡 Confuses customers and 🟢 Invisible.

*Handling.* The triage goes to the GC (general counsel) or the escalation person named in the config. It must not be sent to the CLM (contract lifecycle management system) or approvals workflow, and the counterparty must not be told the company will sign.